**Why an agent's elapsed time can go stale**

Suppose an agent was shown `[elapsed 252s]` and then began a long response that runs several server-side tools. Real time moves on, yet 252 seconds remains the newest figure it has until the Messages API call comes back. The cause is that a response being sampled on the server cannot receive injected text. In the Claude Cookbook's Python recipe on multi-agent teams under latency pressure and budgets, this limits the team clock line: the client code, or harness, gets to stamp it only in the gaps between calls.